A junior developer is reading through the Zoom MCP planning skill in the partner-built Zoom plugin from Anthropic's knowledge-work-plugins repository. He is not sure which tools his setup actually has connected, and he wonders where to turn next once the plan is done.

The skill, setup-zoom-mcp (run as `/setup-zoom-mcp`), gives him pointers for both. A note at its top says to see CONNECTORS.md on meeting unfamiliar placeholders or when needing to check which tools are connected, so that file is where he checks his connections. Under its related skills it names two others: design-mcp-workflow and choose-zoom-approach. Setup-zoom-mcp itself plans a Zoom MCP workflow and decides between MCP alone and a hybrid REST API + MCP architecture, and relevant skill links are one part of its output.